**MCP toolset and memory toolset compared on a Bedrock agent**

In the Anthropic Terraform provider, `anthropic_beta_bedrock_agent` describes a Managed Agents agent on Amazon Bedrock. Two entries in its `tools` list share a layout: `mcp_toolset`, for tools from an MCP server, and `memory_toolset_20261030`, for the memory tools. Each offers an optional `default_config` and an optional `configs` list of per-tool overrides, but the rules differ.

| | `tools.mcp_toolset` | `tools.memory_toolset_20261030` |
|---|---|---|
| Required field in a `configs` entry | `name` | `name` |
| Values for `name` | The MCP tool's name, 1-128 characters | One of seven fixed values |
| Scope of `default_config` | Tools from that MCP server | All tools in the set |

An MCP entry's `name` is a string bounded by length, with no list of available values in the schema. A memory entry's `name` is chosen from "memory_list", "memory_read", "memory_search", "memory_write", "memory_str_replace", "memory_append" and "memory_delete", and no tool may be configured by more than one entry.

For MCP tools, `default_config` contains two optional attributes. One is the Boolean `enabled`, which states whether tools are enabled by default, and the other is `permission_policy`, the default policy for that server's tools. For memory tools, `default_config` as a whole defaults to `enabled` true and `permission_policy` `always_allow`. Removing the memory `default_config` from the configuration keeps the current value, although editing or moving the list entry can reset it.

The memory toolset also documents how a null `configs` is handled: it counts as an empty array, which means no per-tool overrides.